**Giving one department a template that others don't get**

An organization may want Slides for its sales department and Data for its analysts only. On Claude Enterprise plans, this is done with custom roles, since each artifact template comes with a capability of its own. Access to standalone Claude Design at claude.ai/design is handled apart from the Design template, through a separate capability.